Suppose a Python kept-thinking test for Claude API compaction (beta) is rewritten for a PHP or Go service. It still configures what happens to mismatched thinking blocks and still reads which ones were dropped, but the snake_case names `block_binding`, `prefix_mismatch_behavior` and `input_transformations` change. PHP, like Java, uses camelCase: `blockBinding`, `prefixMismatchBehavior` and `inputTransformations`. Go shares PascalCase with C#, which gives `BlockBinding`, `PrefixMismatchBehavior` and `InputTransformations`.